**Model and service tier are already in my grouping, yet some per-token rates I derive from Claude's analytics reports still look like averages of different prices. What else can I split on?**

Three more dimensions are available on the Usage and Cost Analytics API's `GET /v1/organizations/analytics/cost` and `GET /v1/organizations/analytics/usage` endpoints: `context_window`, `speed` and `inference_geo`. Add each one wherever prices differ by it, and add it to both reads so that the cent amounts and the token counts are split the same way. For example:

```
group_by[]=model
group_by[]=service_tier
group_by[]=context_window
```

The cost read also keeps its `token_type` grouping. If the model's price changes with prompt length (long context pricing), check the derived rate against Anthropic's Pricing page before you rely on it.